An exception without a stated consequence is not actionable, so every late job, machine down, material shortage and quality hold in the morning report is tied to a commitment. The tie is the `sales_order` on the work order. If that link is missing from the data, guessing the order from part and customer is forbidden; a single statement appears with the affected count: "commitment impact not traceable: no work order to sales order link in the ERP". This handling is defined by `daily-production-report` in Anthropic's Claude for Manufacturing plugin.